**My team lead asked why we'd follow the listener pattern from the Claude Agent SDK email-agent demo. What's the case for it?**

The email-agent demo (`anthropics/claude-agent-sdk-demos`) names several benefits for listeners, the TypeScript files that respond to email events. They are flexible, since you can change behavior without modifying the core system. They are powerful, because a listener has full access to email operations plus AI reasoning from Claude subagents through `context.callAgent()`. They are type-safe, with schema validation ensuring that AI outputs come back in the correct form. They are also auditable: all executions are logged with timing and results. Keep in mind that the demo's Finance Email Labeler example marks its `callAgent()` option as applying "when callAgent is implemented".